`ThinkingConfigAdaptive` is the type that selects adaptive thinking for a Claude API request in the Anthropic Rust SDK (beta); a new value goes to the builder's `.thinking()` method. Effort is set in a different place, inside the output config through `OutputConfig::new().effort(...)`:

```rust
let params = MessageCreateParams::builder()
    .model(Model::ClaudeOpus5_6)
    .max_tokens(1024)
    .messages([MessageParam::user("Hello, Claude")])
    .thinking(ThinkingConfigAdaptive::new())
    .output_config(OutputConfig::new().effort(EffortLevel::High))
    .build();
```

`EffortLevel::High` is the effort value used here.